**Q: Checking Zoom for meetings once a minute is gentle enough to be the recommended approach, right?**

No. The Zoom plugin's rate-limits reference, in Anthropic's knowledge-work-plugins repository, uses exactly that pattern as its example of what to avoid, because each poll uses API quota:

```javascript
// DON'T: Poll every minute
setInterval(async () => {
  const meetings = await getMeetings();  // Uses API quota
}, 60000);
```

It advises receiving webhook events instead, so that Zoom notifies the app when something changes. The example handler accepts `POST /webhook`, acts on the `meeting.started` event, and answers with status 200:

```javascript
// DO: Receive webhook events
app.post('/webhook', (req, res) => {
  const event = req.body;
  if (event.event === 'meeting.started') {
    handleMeetingStarted(event.payload);
  }
  res.status(200).send();
});
```